**Can I preview what `ant apply` will change?**

*I'm nervous about running this against our real Managed Agents setup. Will it just start changing things?*

You get to see a plan first. `ant apply` (Anthropic's `ant` CLI, 2.18.0 or later) syncs resource files to the Claude API, and you can run it two ways:

```sh
# print the plan with every field, change nothing
ant apply --dry-run -v agents/summarizer.md environments/cloud.yaml

# print the plan, then ask
ant apply agents/summarizer.md environments/cloud.yaml
```

The first command is a pure preview. The second prints the plan and asks (y)es / (n)o / (d)etails, and that prompt needs a terminal. Without a terminal, `ant apply` prints the plan and exits, and it applies only with `--yes`.